Joining or starting a meeting or webinar with role-appropriate credentials comes third in a Zoom Meeting SDK Web Client View app. It follows SDK initialization, during which event handlers are registered, and then authentication of the SDK session/token. Once in the meeting, the app handles in-meeting events along with network and media state updates. The Zoom plugin's 5-Minute Preflight Runbook for Web Client View, in Anthropic's knowledge-work-plugins repository, sets out this four-stage lifecycle order for developers to confirm.